`github_repository` is one of the resource types shown in the example response of List Session Resources, a beta Claude API endpoint for Managed Agents sessions. The example object includes a `url` for the repository, a `mount_path`, and a `checkout` object with a `name` and a `type`:

```json
{
  "id": "sesrsc_011CZkZCKr6eXym1gWMPdQiu",
  "created_at": "2026-03-15T10:00:00Z",
  "mount_path": "/workspace/example-repo",
  "type": "github_repository",
  "updated_at": "2026-03-15T10:00:00Z",
  "url": "https://github.com/example-org/example-repo",
  "checkout": {
    "name": "main",
    "type": "branch"
  }
}
```